**Traffic wrongly refused and traffic wrongly allowed**

Sandbox networking can go wrong in opposite ways on self-hosted Claude Managed Agents 0.20.0. Data might escape on Kubernetes if the cluster's network plugin is one of those that lets pings slip past network policies, so verify that pings are blocked. Legitimate requests, meanwhile, can be refused when a hostname contains uppercase letters. Search sandbox code for such hostnames and lowercase them wherever the code uses the egress gateway.